Reading certificate details by eye is how a developer at a car wash franchise has been vetting new files for Claude's connection to the membership database. She wants commands that give a definite answer.

For an MCP tunnel in Claude Enterprise with your own certificates, three OpenSSL 3 commands test trust, hostnames, and the key. She runs them where `ca.crt`, `tls.crt`, and `tls.key` are kept, replacing `docs.abc123.tunnel.anthropic.com` with one of her routes' hostnames:

```bash
openssl verify -CAfile ca.crt -no-CApath -no-CAstore -x509_strict -purpose sslserver \
  -auth_level 2 -verify_hostname docs.abc123.tunnel.anthropic.com tls.crt
openssl x509 -in tls.crt -noout -ext subjectAltName
[ "$(openssl x509 -in tls.crt -noout -pubkey)" = "$(openssl pkey -in tls.key -pubout)" ] && echo "key matches"
```

These commands compare only local files. An Owner should first confirm that the certificate authority (CA) is active on the tunnel, unless it was added earlier in the same task.